A developer at an auction-house software vendor has copied the project ID into a message for Anthropic, assuming the value that worked during linking will work again. The vendor writes lot descriptions with Claude and wants approval to store retained prompts in its own bucket.

Enterprise Frontier Safeguards (EFS) on Claude models on Google Cloud (Google managed), now in beta (Preview), uses two different identifiers. Linking in the Verification Portal takes the project ID. The approval request to the Anthropic account team takes the project number, which this command prints:

```bash
gcloud projects describe PROJECT_ID --format='value(projectNumber)'
```

The developer runs it for each project that will call Claude with EFS. Two more items go in the request: the Anthropic organization's name, and whether the vendor will use its own encryption key.